Monday morning brings a ticket to the campus help desk. An adjunct instructor, Rafael, can no longer open the Claude Pro account he registered with his university email, and he asks whether it was erased.

It was not. The university enabled "Enforce SSO for Claude.ai" on its Claude for Education account, and Rafael was never added to the university's single sign-on (SSO) application. Under that combination, users with existing Free, Pro, or Team accounts under their university email lose access. The accounts are not deleted, but they can no longer be accessed because the user is unable to log in via SSO.

Administrators should weigh this before enabling the setting. Users who are added to the SSO application keep access to their existing accounts, and users left out can rely on "Continue with email" only while enforcement is not enabled.